Kofi, a data analyst at a logistics firm, wrote a rule to flag a shell command, asked Claude to run that command, and saw no message at all. He wants to find out why nothing happened.

When a hook from the hookify plugin (anthropics/claude-plugins-official) doesn't trigger, the hookify help advises three checks. The rule file has to be in the `.claude/` directory. Its frontmatter should have `enabled: true`. The `pattern` has to be a valid regex. Hookify patterns use Python regex syntax, so Kofi can test his directly from a terminal:

```bash
python3 -c "import re; print(re.search('your_pattern', 'test_text'))"
```

He replaces `your_pattern` with the rule's pattern and `test_text` with the command he expected it to catch. After he fixes the file he doesn't need a restart, because hookify rules take effect immediately.